To tell private chat messages apart from public ones in the Zoom Video SDK for Web, an app inspects a flag on the message payload. The partner-built Zoom plugin in anthropics/knowledge-work-plugins demonstrates this in its React chat component, where a private message gains the CSS class `private` and a badge reading "(private)":

```typescript
{msg.isPrivate && <span className="private-badge">(private)</span>}
```

The plugin's key point on handling private messages names the flag to check: `isPrivate`.